Three questions help a business that serves customers with Claude decide who holds the storage. Does the customer need safety data to remain in their cloud account? Does the customer need the power to revoke their key? A yes to either one points to the customer's own bucket and key in Enterprise Frontier Safeguards (EFS). The third question pulls the other way: must the business's prompts stay out of the customer's view? If so, EFS calls for the business to hold the bucket itself.